An authoritative list of Zoom Accounts API endpoints is available inside the partner-built Zoom plugin for Claude. The methods and paths in that list were generated from the `paths` object of the official Zoom API Hub, so the list mirrors the API Hub's OpenAPI document for Accounts. The inventory lives in the plugin's rest-api skill, in Anthropic's anthropics/knowledge-work-plugins repository on GitHub, under the file name `references/accounts.md`.